**Sensitivity label blocking in Claude for Outlook**

An organization can block email from Claude for Outlook by sensitivity label. Where it does, an email with a blocked label, or one whose label Claude was unable to check, leads Outlook to show "Claude is unavailable for this email" or "Can't check this email's label". Administrators deploying the add-in with label blocking should also grant Microsoft Graph consent, because until they do, people get "Can't check this email's label" on the email they receive.